A Go service at a stage-lighting rental company watches its booking agent's sessions and pages someone on every `session.error` event. One evening a reservation lookup fails because the inventory MCP server rejected the agent's token, and no page goes out.

The agent authenticates with a `wag` credential, a workload authorization grant in Claude Managed Agents (beta, available by request). Such failures surface in two places. `session.error` covers failures while the session connects to the server. If Anthropic can't get a valid token, or the MCP server rejects the token, during a tool call, the session instead emits an `agent.mcp_tool_result` event with `is_error` set.

The watcher has to inspect tool results too. The field is `IsError` in the Go and C# SDKs and `isError` in Java and PHP. To retry, the service sends the session another message.